**A colleague has an older EFS storage template from a past project. Can I reuse it for our new S3 bucket, and which region should I deploy in?**

Don't reuse it. A new bucket for customer-owned storage in Enterprise Frontier Safeguards (EFS, in beta), the feature that keeps Sealed Safety Data in your own AWS account, should be built only from the file that the Claude Console's **Connect storage** dialog hands you. That file creates seven IAM roles; an earlier file creates roles with fixed names instead.

As for the region, use the one you typed into the dialog for every resource. The file's header may name a different region, and when the two disagree, the dialog's region is the one to follow.